When a new pod of a Claude Enterprise MCP tunnel shows `CreateContainerConfigError` during a Helm rollout, turn to the Secret for the connect token. Two questions settle it: does the install point to the right Kubernetes Secret, and does that Secret have a `connect-token` key? The Helm value that supplies the Secret's name is `tunnel.connectTokenSecret`.